Staff at a florist's wholesale shop want a screen in the back room to update when the overnight order-planning agent starts, fails to start, or has its schedule paused. The developer would rather not refresh a history page all night.

Webhooks in Claude Managed Agents (beta) cover both needs for a scheduled deployment, the resource that starts agent sessions on a cron schedule. Deployment events report lifecycle changes, such as the deployment being paused, unpaused or archived. Deployment run events report the outcome of each scheduled run, where a run is the record of one trigger attempt.

A `deployment_run` webhook event carries the run's ID in `data.id`. The shop's handler takes that value and fetches the single run:

```
GET /v1/deployment_runs/{deployment_run_id}
```

The returned run holds a `session_id` if it succeeded, or an `error` if session creation was rejected.